The Claude Code Analytics API supports one kind of deployment: it tracks only Claude Code usage on the Claude API. Claude Code deployments that run elsewhere are not covered by its daily metrics. Organizations using Claude Platform on AWS, for instance, view their Claude Code usage on the **Usage** page in the Claude Console instead of calling this Admin API endpoint.